A landlord has a rental application saved as a fillable PDF and wants Claude's help completing it while watching the boxes fill in. The `/pdf-viewer:fill-form` command does this. It belongs to the PDF Viewer plugin in Anthropic's GitHub repository anthropics/knowledge-work-plugins, and its description reads "Fill PDF form fields interactively with live visual feedback." The form opens in a live viewer, where the landlord sees each field as it is filled and can undo or edit entries.

The command takes an optional argument, a file path or a URL, shown in its argument hint as `[path-or-url]`. The landlord can name the file directly:

```
/pdf-viewer:fill-form rental-application.pdf
```

A link to a PDF works in the same position.